Respiro, Kostiantyn Vlasenko's iOS stress management app, was live on the Apple App Store and had hundreds of users, according to Anthropic's profile of May 1, 2026. The same profile said the app ran on an architecture involving 15+ specialized subagents, which Vlasenko built and orchestrated himself. By his account, the path from the initial idea to a full-featured, App Store-ready version took just under six weeks.